**Decision guide: reading a "path escapes plugin directory" message in Claude Code**

This error tells you that a plugin component path leads outside the plugin's directory or couldn't be confirmed inside it. Claude Code discards the path and still loads the remainder of the plugin. Use the details of the message to choose a fix.

**Are you only a user of the plugin?** Report the message to the author. The file changes below are for maintainers.

**Is it a path the plugin declares?** In `commands path escapes plugin directory: ./../shared.md`, the word `commands` is the field in `plugin.json` or the marketplace entry that declared the path. `claude plugin` commands print the same error as `Path escapes plugin directory: ./../shared.md (commands)`. Relocate the file into the plugin and reference it with a `./` relative path.

**Does it lead out through a symlink?** When the path, or a folder above it within the plugin, links outside the plugin, swap the link for a copy of what it points to.

**Is it the full path of one of a marketplace plugin's own files?** Claude Code skipped that file because it couldn't confirm that the file is inside the plugin, or inside the marketplace for a plugin in a local marketplace. The labels are `hooks` for `hooks/hooks.json`, `monitors` for `monitors/monitors.json`, and `skills` for a root `SKILL.md`.

**Does it mention a backslash?** Claude Code on macOS and Linux refuses any component path containing one, even inside the plugin, while Windows loads it. Use forward slashes, as in `./commands/deploy.md`.

**Does it end with `EACCES`?** Restore your execute permission on each directory leading to the named file or folder. Start with the directories above the path, then follow every symlink and check the directories leading to its target.